Preparing for a contract negotiation can call for a strategy with redlines ranked by priority and fallback positions to go with them. Reviewing a vendor or customer agreement, or comparing each clause with an organization's standard positions, is related work. All three tasks appear in the description of one skill in Anthropic's Legal Productivity Plugin, the one named review-contract, published in the anthropics/knowledge-work-plugins GitHub repository.